Rosa, a freelance grant writer, is following an older video tutorial on Claude projects. The narrator mentions a "selected style" and stars a project for quicker access. Rosa hunts around her screen for both controls and begins to think something is wrong with her account.

Nothing is broken; Claude's interface has changed since that video was recorded. The "selected style" came from the "Use style" menu, which has been deprecated. Skills now do that job, so Rosa should look to Skills for what she would once have chosen from that menu. The project page is different too: a project is now pinned instead of starred. To mark her grant-writing project the way the narrator did with a star, Rosa pins it. For tone rules that belong to this one project, she can also use project instructions, which apply to every chat in it.